Agent view in Claude Code, the single place for managing all of a user's sessions that Anthropic introduced on May 11, 2026, can be opened in two ways. A user who is inside any session presses the left arrow. A user at the terminal runs this command:

```
claude agents
```